An operating partner at a private equity firm spends much of each quarter answering the same questions about the companies her funds own: how they are performing, how their values moved and what drove fund returns. Her firm already keeps those numbers in Chronograph, and she wants Claude to work from them.

Chronograph GP is the plugin for this. It is listed in the Claude marketplace and built for private capital GP teams, meaning the general partners who manage funds. Its listing describes its scope as "portfolio monitoring, valuations, and analytics," and the work runs against the team's own Chronograph data, which is why it suits a firm that already holds its records there. To get it, she opens the listing at claude.com/marketplace/plugins/chronograph-gp and selects "Add to Claude."